**Iterating on a Claude Sonnet 5 review prompt**

Prompt iteration for code review means revising the wording, rerunning it and measuring the outcome. With Claude Sonnet 5, the recommended test bed is a subset of the developer's evals or test cases. The gains to validate are in recall, the share of real bugs that get reported, or in F1 score, which combines recall with precision.